**How can I tell if prompt caching is actually kicking in with the Python SDK?**

Check the `usage` object on the response. Prompt caching in the Claude API reuses a previously processed request prefix, and three fields show how the input tokens were split:

```python
print(response.usage.cache_creation_input_tokens)  # written to cache
print(response.usage.cache_read_input_tokens)      # served from cache
print(response.usage.input_tokens)                 # uncached
```

Tokens in `cache_creation_input_tokens` were written to the cache and cost about 1.25x. Tokens in `cache_read_input_tokens` came out of the cache at a reduced price, and that price differs by model. The `input_tokens` field counts the uncached tokens, which are billed at full cost. A nonzero `cache_read_input_tokens` is your evidence of a cache hit.